The last `cache_control` breakpoint in a Claude API request marks where the cached prefix ends, so moving dynamic content past it is one of three ways to repair a silent invalidator, a changing piece of the prefix that breaks prompt caching without an error. The second way is to make the piece deterministic, for example with `json.dumps(d, sort_keys=True)` in Python. The third is deletion, which fits when the content isn't load-bearing.